**Q: I enabled the Claude Code sandbox on a fresh WSL2 install. If something it needs is missing, it'll refuse to run commands, won't it?**

Not by default. On Linux and WSL2, the Bash sandbox needs `bubblewrap` and `socat`. If the sandbox can't start, Claude Code runs commands unsandboxed even though `sandbox.enabled` is `true`, unless you also set `sandbox.failIfUnavailable`:

```json
{
  "sandbox": {
    "enabled": true,
    "failIfUnavailable": true
  }
}
```

With both keys `true`, Claude Code exits with an error at startup when the sandbox fails its check for platform support and dependencies. One exception applies: in an Anthropic-hosted environment, Claude Code can start anyway and run commands unsandboxed. `failIfUnavailable` defaults to `false`.